**Our last rollout announcement went badly and people felt ignored. Does the change-request skill in Anthropic's Operations plugin have any guidance on how to tell people about a change?**

It does. The change-request skill, part of the Operations plugin in the anthropics/knowledge-work-plugins repository, sets out five communication principles:

1. Explain the **why** before the **what**.
2. Communicate early and often.
3. Use multiple channels.
4. Acknowledge what's being lost, not just what's being gained.
5. Provide a clear path for questions and concerns.

If people felt ignored, the last two principles apply most directly, since one asks you to name the losses and the other gives people somewhere to raise concerns.